# Questions and answers: setting up a Claude Agent SDK project

**My TypeScript agent script uses top-level `await`. What makes that work?**

There are two ways, depending on the project. A new project can declare itself as ES modules with `"type": "module"` in `package.json`. An existing CommonJS project can stay as it is and name the script `agent.mts` in place of `agent.ts`, because tsx treats that extension as an ES module.

**What is the full command list for a brand-new TypeScript project?**

```bash
npm init -y
npm pkg set type=module
npm install @anthropic-ai/claude-agent-sdk
npm install --save-dev tsx
```

The line `npm pkg set type=module` is the one that sets `"type": "module"`.

**Which of those commands does an existing TypeScript project need?**

Only the last two: `npm install @anthropic-ai/claude-agent-sdk` and `npm install --save-dev tsx`.

**Why is tsx installed?**

It runs TypeScript files directly, and it is added as a development dependency in both new and existing projects.

**Do I have to convert my CommonJS project to ES modules?**

No. The `.mts` extension on the agent script avoids converting the whole project. Use `agent.mts` wherever the create and run steps would otherwise use `agent.ts`.

**What is the equivalent for Python with pip on macOS or Linux?**

Create a virtual environment, activate it, and install the Python package into it:

```bash
python3 -m venv .venv
source .venv/bin/activate
pip install claude-agent-sdk
```